**I'm new to the `openshell-policy` quickstart in claude-quickstarts. How does the policy advisor guide get into its sandbox, and do I need to do anything if I run a different OpenShell release?**

The sandbox image copies it in. NVIDIA OpenShell's supervisor installs the guide's two files at `/etc/openshell/skills/` itself, but under the OpenShell 0.1.2 docker driver they never arrive, because the workload runs non-root with no capabilities and cannot be written to. The quickstart's image therefore copies the two files to `/etc/openshell/skills/` instead.

The copies in `sandbox/openshell-skills` are taken unmodified from OpenShell v0.1.2. The quickstart tells you to replace them with the same files from the OpenShell release you run, so on another release, swap in that release's versions.